**A Windows copy of Claude Science that runs but isn't installed**

On Windows, an opened copy of the retired Claude Science desktop app can keep working without being installed. The app reports this condition with a message saying it was not installed because the file could not be confirmed. Downloads of the app have ended, so there is no new copy to fetch. Where an IT team hands out the app, they are the people to ask why confirmation of the file failed on that PC.